Error handling will not catch a Claude API prompt that is marked for caching yet below the model's minimum length, since the request goes through normally and is just not cached. Detecting it means looking for two zeros in the response usage, one for tokens written to the cache and one for tokens read from it; a too-short prompt is the likely cause. The fields are `cache_creation_input_tokens` and `cache_read_input_tokens`, spelled `CacheCreationInputTokens` and `CacheReadInputTokens` in C# and Go, and `cacheCreationInputTokens` and `cacheReadInputTokens` in Java and PHP.